**Q: One of our plugins is in a private Bitbucket repo. How do I get it into our repository-synced Claude org marketplace?**

Copy it into the marketplace repository. On Claude Team and Enterprise plans, only certain GitHub, GitHub Enterprise, and GitLab sources can be private. Every other plugin source is fetched without credentials, so it must be a public repository on github.com, gitlab.com, or bitbucket.org. Sources on any other host are rejected.

Your private Bitbucket repository doesn't qualify, so bring the plugin folders into the marketplace repository. A git subtree works well, as does a CI step that vendors the files. Then change each plugin's source in `marketplace.json` to a relative path:

```json
"source": "./plugins/my-plugin"
```